**Q: Is putting the tunnel domain in the CN all I need, or does the proxy cert for a Claude MCP tunnel also carry a wildcard?**

The quickstart for MCP tunnels (research preview on Claude Platform) goes further than the CN. It writes an OpenSSL extensions file, `data/tls.ext`, whose subject alternative names list both the tunnel domain and its wildcard. On macOS or Linux, with `TUNNEL_DOMAIN` exported:

```bash
cat > data/tls.ext <<EOF
subjectAltName = DNS:${TUNNEL_DOMAIN},DNS:*.${TUNNEL_DOMAIN}
authorityKeyIdentifier = keyid,issuer
extendedKeyUsage = serverAuth
EOF
```

The other two lines set `authorityKeyIdentifier` to `keyid,issuer` and `extendedKeyUsage` to `serverAuth`. You apply the file when your CA signs the server certificate, by passing `-extfile data/tls.ext` to `openssl x509 -req`.